# Reading the nulls in a `compliance_review_item`

Several fields in a flagged-message read can be empty, and each empty value has its own meaning. The object in question comes from the beta Safety Cases API when you read a message listed in a Safety Case, a case that Anthropic sends for your team's review. It holds the stored exchange in `details.content` and the recorded sender in `actor`, along with `item_id`, `organization_id`, `workspace_id`, `user_profile_id`, `created_at`, `content_expires_at`, and `read_reason`.

**`details.content.response` is `null`.** No response was stored. Work from the rest of `details`: `message_id`, `model`, and the stored `request`, which in a `create_message` content object includes fields such as `model`, `max_tokens`, and `messages`.

**`actor` is `null`.** Anthropic recorded no sender for this message.

**`actor.email_address` is `null`.** On Claude Platform this field belongs to `user_actor`, the type produced by a personal key or a user's sign-in. In an organization without a parent organization it is never filled, and other organizations can see `null` as well. Use `user_id` to identify the account. The other Claude Platform senders carry different identifiers: a workspace key appears as `api_actor` with `api_key_id`, and a service account appears as `service_account_actor` with `service_account_id`.

An empty value is different from an unfamiliar one. A typical read shows this:

```json
"read_reason": { "type": "safeguards_review" }
```

Anthropic can add other types for `read_reason`, for `actor`, and for `content_unavailable_reason`. A tool that processes reads should pass an unrecognized type through and continue.